An interview-practice coach built on the Claude API asks candidates a dozen follow-up questions per session. Its developer counted the tokens in the opening exchange, multiplied by monthly messages, and wrote the result down as the cost baseline. The figure shown in the Console for last month doesn't match it.

Comparing an estimated baseline with a known monthly bill is a recommended sanity check, and a mismatch has a usual suspect: conversation history that grows over multiple turns. A single-turn estimate leaves that growth out.

She rebuilds the estimate around a whole session, using `count_tokens`, which returns a token count without running inference, on the prompt as it stands at each turn. If the app logs `usage` objects, rolling them up per task rather than per request gives a baseline from real history at no cost.